Sofia publishes a neighborhood newsletter and wants a short TypeScript script that asks Claude for headline ideas, with no framework or wrapper function around it. The Claude API TypeScript quickstart matches that shape. Setup initializes the package and sets its type to `module` before installing the Anthropic TypeScript SDK:

```bash
mkdir claude-quickstart && cd claude-quickstart
npm init -y
npm pkg set type=module
npm install @anthropic-ai/sdk
```

Her `quickstart.ts` imports `Anthropic` from the package and awaits the Messages API request at the top level of the file:

```typescript
import Anthropic from "@anthropic-ai/sdk";

const client = new Anthropic();

const message = await client.messages.create({
  model: "claude-opus-5-6",
  max_tokens: 1000,
  messages: [{ role: "user", content: "Suggest headlines for a story about a new playground." }]
});

for (const block of message.content) {
  if (block.type === "text") {
    console.log(block.text);
  }
}
```

With credentials from `ant auth login` or `ANTHROPIC_API_KEY` in place, Sofia runs it using `npx tsx quickstart.ts`.